# Troubleshooting the computer-use-demo verification setup

The `verify` skill for the computer-use-demo in Anthropic's claude-quickstarts repository has Claude run the demo in a Docker container named `cu-verify` and drive its Streamlit app with Playwright. Several known pitfalls have recognizable symptoms.

**The chat never appears.** For the Anthropic provider, the sidebar demands a non-empty API key before it renders the chat. Setting `ANTHROPIC_API_KEY` in the container's environment pre-fills the field.

**Copied code has no effect.** Overwriting the baked-in sources with `docker cp computer_use_demo/. cu-verify:/home/computeruse/computer_use_demo/` avoids a rebuild, but only if it is done before the first browser session compiles the script. Once a session has run, Streamlit's file watcher misses such replacements.

**The container reports `tint2: could not open display`.** That message follows `docker restart`, which trips over a stale X lock. Recreating the container is the skill's remedy.

**Requests from an earlier run are missing from the log.** A new Playwright run means a new Streamlit session, and the "HTTP Exchange Logs" tab lists only the requests made in the current one. The log has to be captured in the run that produced the traffic.

**Async tests do not run, and nothing complains.** When `PYTEST_DISABLE_PLUGIN_AUTOLOAD` is set in the shell, `pytest` skips every async test silently. Either unset the variable or load the plugin explicitly by running `pytest` with `-p pytest_asyncio`.